**Non-matching strict call: side effects on the same request**

A non-matching strict tool call is one that misses its schema or names a client tool absent from the request, on a Claude API request using `strict: true` tools. It can alter the remainder of that request. Thinking the response doesn't return can count toward your output token limit. The response might include no more thinking blocks. Compaction at a token threshold might not run again until your next request, and the same goes for tool result clearing.